A truncated agent response counts as a failed attempt, not a usable result, and the Claude API flags it with `stop_reason: max_tokens`. To make that outcome uncommon, give agentic requests room for 64,000 tokens per response, or the maximum of 128,000 if one cut-off attempt costs a lot. Responses allowed to grow that large should be streamed. The parameter that holds this number is `max_tokens`.